**Create User Profile: layout of the request body**

The Create User Profile body on the Claude API (`POST /v1/user_profiles`, which registers a platform's end customer) has two levels. `name` and `metadata` sit at the top. `account_status`, `country`, `entity_type`, `onboarded_at` and `reference_id`, the platform's own reference for the customer, are nested in `external_user_details`. The legacy beta headers `user-profiles-2026-03-24` and `user-profiles-2026-08-18` do not accept that object and take a top-level `external_id` instead.

```json
{
  "external_user_details": {
    "account_status": "active",
    "country": "US",
    "entity_type": "business",
    "onboarded_at": "2024-11-02T08:15:00Z",
    "reference_id": "user_12345"
  },
  "metadata": {},
  "name": "Example User"
}
```